Everything at a regional news aggregator already runs through Amazon Bedrock, and the editors now want headlines condensed in Hindi and Indonesian. The backend developer wonders whether Claude's language abilities are limited to Anthropic's own API.

They are not. On Amazon Bedrock, multilingual support is available for all Claude models through the Messages API. The same holds on Amazon Bedrock (bedrock-runtime), Claude Models on Google Cloud (Google managed) and Microsoft Foundry. The developer can stay on Bedrock and name the target language, such as Hindi, in the system prompt.

One limit affects later planning. For these four platforms, multilingual availability is listed for the Messages API alone, and Claude Managed Agents does not appear. Should the team want a multilingual agent on Managed Agents, the platforms that list it are the Claude API, Claude Platform on AWS and Claude Models on Google Cloud (Anthropic managed).